`organization_role` appears on each member returned by the Claude Compliance API's List organization users endpoint, `GET /v1/compliance/organizations/{org_uuid}/users`. It gives the user's built-in role within the organization, such as `admin` or `developer`. This built-in role is distinct from any custom RBAC (role-based access control) roles that may also be assigned to the same user.